To shrink payloads, a wedding-speech writer built on the Claude API filters saved chats down to plain text before resending a declined request to another model. Since the team began attaching a fallback credit token to those retries, the token no longer matches.

The filter is the cause. What to do with earlier `thinking` and `redacted_thinking` blocks depends on the kind of retry:

- **Server-side or client-side fallback:** the blocks are handled for you.
- **Your own retry with a credit token:** send the blocks unchanged, because removing them fails the match.
- **Your own retry with no token:** keep them or remove them, and keep them when the fallback model can read them.

The team should skip the filter whenever a token is attached. Blocks that the fallback model can't read are dropped by the API, with no error and no bill.